The Meko plugin in the Claude marketplace lists eight tools whose names begin with `memory_`. Memory in Meko is the searchable store into which it extracts facts from saved AI conversations, and agent memory can be shared selectively with teammates, whether they are agents or humans. The eight tools are:

```
memory_add
memory_search
memory_get_all
memory_get_by_id
memory_update
memory_promote
memory_delete_by_id
memory_delete_all
```